If a Claude Code install command on Windows only prints script text and installs nothing, run the complete install command. Allowing the npm shims to run is the fix when Windows reports `PSSecurityException` or `running scripts is disabled on this system`. A file held by another process calls for clearing the downloads folder and trying again, and it shows up as `The process cannot access the file ... because it is being used by another process`.